A client following a Claude Managed Agents session may have to reconnect, and it may have to filter out events that it has already seen. Reconnection and deduplication are both part of working with events and streaming in Claude Managed Agents. The same area includes patterns for steering and the stream-first ordering, all built around an event stream that has more than one event type.